Department heads at Kwame's company liked the weekly digest that Claude made, and now each one asks why their team got so little space. Kwame, who leads internal projects, is considering writing separate reports for design, support and legal himself.

A follow-up prompt in the same conversation can grow the newsletter artifact, the interactive page that Claude created, into a full online publication. He tells Claude to include more channels in its search and to create a corresponding section for each, then asks for depth:

```
Turn this artifact into a complete online publication with
clickable sections and full articles. Give each department its
own section with more in-depth analysis, charts, pull quotes,
and context.
```

This adds more pages and mimics a full publication, with readers clicking through to their own department's section.